# How to install a desktop extension that your organization uploaded to Claude Desktop

A desktop extension is a local Model Context Protocol (MCP) server, packaged with MCPB (MCP Bundles), that runs on your device inside the Claude desktop app. On Team and Enterprise plans, your organization can upload extensions of its own, and it can also restrict the set of extensions that members are able to install. You need to be signed in to claude.ai in the desktop app.

1. Open **Settings > Desktop app** in the Claude desktop app and select **Manage** next to **Extensions**. Some **Settings** menus have an **Extensions** row. If yours does, select that row in place of **Desktop app** and **Manage**.
2. Select **Browse extensions** to open the extension directory.
3. Select the extension that your organization uploaded.
4. Select **Install**, and then confirm.

## What the extension can reach

Once installed, the extension runs on your computer with your own user permissions, so it can access only what you can access. It sends no data out unless it was explicitly designed to do so.

## If an extension is turned off

An extension on your **Extensions** page may show **Disabled** together with the message **Not allowed in your current organization.** That combination means Claude Desktop turned the extension off. Ask an Owner to allow it. If you installed it from an `.mcpb` file, ask the Owner to upload it and add it to the allowlist so that you can install it from the directory with the steps above.

Your organization can also turn extensions off altogether, in which case **Extensions** doesn't appear in settings.